**Q: I'm new to AI. What's it doing when it "thinks", should I believe its answers, and what does it know about me?**

Claude Academy's AI Fluency collection has one piece for each question. The video "What happens when you talk to AI?" walks through what goes on under the hood while an AI appears to be "thinking". "Can you trust what AI tells you?" takes up whether an answer deserves trust when it arrives confident, well-organized, and perhaps even cited. "What does AI know about me?" looks at what an AI actually knows once you give it personal details, such as medical questions or money worries.